**Can we onboard another big customer without hitting Claude API token limits?** *My manager wants a headroom estimate, and I'd rather not build monitoring just for this.*

The Usage page in the Claude Console (platform.claude.com/spending/api-usage) already has what you need. Besides its token and request charts, it offers **Rate Limit - Input Tokens** and **Rate Limit - Output Tokens**.

For a given rate limit, such as one model's, each chart plots the hourly maximum tokens per minute together with your current per-minute limit. On the input chart, that maximum counts uncached input tokens. The gap between your peaks and the limit is the room you have to grow. The same view shows when you hit peak use and helps you decide which limits to request if the new customer won't fit.